**Q: Which setting switches the Claude Code GitHub Action between waiting for mentions and running by itself?**

The Action works that out from your workflow configuration, based on whether you supply a `prompt` input.

Leave `prompt` out and you get interactive mode, where Claude waits for the trigger phrase (`@claude` by default):

```yaml
- uses: anthropics/claude-code-action@v1
  with:
    anthropic_api_key: ${{ secrets.ANTHROPIC_API_KEY }}
```

Include `prompt` and you get automation mode, where Claude starts without a mention:

```yaml
- uses: anthropics/claude-code-action@v1
  with:
    anthropic_api_key: ${{ secrets.ANTHROPIC_API_KEY }}
    prompt: "Summarize the changes in this pull request"
```

Both modes apply the same checks on who triggered the run: write access to the repository on issue and pull request events, and no unlisted bots.